When the Claude API tools for a feature are Anthropic-defined, their definitions come from Anthropic. A set of that kind was added on October 22, 2024, and it was tied to one model: the upgraded Claude Sonnet 3.5, released on the Claude API that day and billed then as Anthropic's most intelligent model yet. The additions were the computer use tools.